**Which `tool_choice` values are safe with extended thinking? Getting a 400.**

With extended thinking, which is deprecated, only `auto` and `none` work. The two values that force a tool call, `any` and `tool`, return a 400 error from the Claude API, so check whether your request sets one of them.

`auto` and `none` also work with adaptive thinking, which makes them the values that are valid under both thinking types. Adaptive thinking differs on forced calls: it accepts `any` and `tool`, except on models that don't support forced tool use, and the response then opens with the call and contains no thinking block. If you stay on extended thinking, switch to `auto` and state in the prompt when Claude should call the tool.